Bonsai, in its Claude marketplace listing, calls itself "the all-in-one CRM and business tool for freelancers, solopreneurs, and consultants." A CRM is a customer relationship management system, and a solopreneur is someone who runs a business alone. According to Bonsai, the product holds clients, proposals, projects, time and invoices together in one place, so the user does not need a separate app for each of them.